**Q: Kubernetes, self-hosted Claude Managed Agents, no encryption key. Can I leave that entry out of the Secret?**

Leave the value empty if you have no key, but keep the entry. On Kubernetes, the Secret that holds your server's keys must contain an entry named `CMA_STORE__CREDENTIALS_ENCRYPTION_KEY`, even an empty one. That variable is the environment-only form of `store.credentials_encryption_key`, the key that encrypts stored credentials in the PostgreSQL database.

An empty entry doesn't remove the need for a real key. Without one, the server starts only if `store.allow_unencrypted_credentials` is `true`, and it then stores credentials in plain text. A real key is still required if the database has ever had one, if you set `git.allowed_hostnames`, or if you store OAuth credentials without a secret manager.